# How to assemble a coordinator and two specialists in Claude Managed Agents

This guide uses the Anthropic Python SDK and the Managed Agents beta (header `managed-agents-2026-04-01`). Setting `model.effort` needs `anthropic>=0.118.0`.

**Step 1. Create the specialists.** The researcher gets web tools and high effort. The writer gets the same toolset with both web tools switched off, so it works only from what the coordinator hands it.

```python
import anthropic

client = anthropic.Anthropic()
BETAS = ["managed-agents-2026-04-01"]
MODEL = "claude-sonnet-5-5"

researcher = client.beta.agents.create(
    name="standards_researcher",
    model={"id": MODEL, "effort": "high"},
    system="You research US middle school science standards.",
    tools=[{"type": "agent_toolset_20260401",
            "configs": [{"name": "web_search"}, {"name": "web_fetch"}]}],
    betas=BETAS,
)
writer = client.beta.agents.create(
    name="lesson_writer",
    model={"id": MODEL},
    system="You write middle school lesson plans.",
    tools=[{"type": "agent_toolset_20260401",
            "configs": [{"name": "web_search", "enabled": False},
                        {"name": "web_fetch", "enabled": False}]}],
    betas=BETAS,
)
```

**Step 2. Read the echoed model configuration.** The create response returns the resolved model settings, including fields you left out. The researcher should report `high`, and the writer should report the model's default effort.

```python
for agent in (researcher, writer):
    effort = getattr(agent.model, "effort", None)
    print(agent.name, agent.version, effort and effort.type)
```

A value of None means your organization's beta header doesn't carry the effort feature yet. The API drops the field instead of rejecting the request, so this printout is where you notice.

**Step 3. Create the coordinator.** Pass a `multiagent` roster that lists the child agent ids. You don't declare spawn or delegation tools; they are injected from the roster.

```python
coordinator = client.beta.agents.create(
    name="unit_planner",
    model={"id": MODEL},
    system="You plan one-week teaching units.",
    tools=[{"type": "agent_toolset_20260401"}],
    multiagent={"type": "coordinator", "agents": [researcher.id, writer.id]},
    betas=BETAS,
)
```

The roster pins each child to the version that is current at this moment. Keep that pin in mind if you update the researcher or the writer later.